**Q: Experienced gateway admin here. How do I prove a user can't spoof the Claude for Government tenant header past our proxy?**

Test whether the appliance overwrites or merely appends. Set the proxy's allowlist to a tenant ID you do not own, then have a test client send its own `Anthropic-Allowed-Tenant-Ids` header containing your real tenant ID. Read the HTTP status from Claude for Government:

- **403** is the correct result, because the proxy's value won.
- **400** means two headers reached the server.
- **200** means the client's value reached the server.

Either of the last two calls for a fix: remove the incoming header and set a single one. The test matters because an append-only rule leaves ordinary traffic working, which hides the problem.